The returns subagent in the support-desk example of anthropics/single-agent-loop-kit had a hard limit at `returns.md:15`, "NEVER create a return unless eligible". The plan from the 2026-10-08 audit found that only the prompt enforced it, because `backend.create_return` did not check eligibility, and it called for moving the limit into the tool. The plan also said that the reason list (`returns.md:18-19`) belongs in the tool schema as an enum, and that the "Remy" persona and forced greeting should be dropped.